Product management that keeps moving without the founder starting it depends on several design decisions. The product timeline and work cycles need a structure. A spec needs defined contents before Claude Code works on a feature. Bug reports need a method for triage and routing, and the weekly metrics report needs a set scope and means of distribution. Such lightweight, repeatable processes are a requirement of the Launch stage in Anthropic's Founder's Playbook, which recommends Claude for designing them.